An admin panel for a language-learning app is taking shape, and its developer wants one screen where staff can browse the lesson files already uploaded to Claude, inspect one, remove an old one or fetch a copy. She was about to build a separate inventory service for this.

The Files API on Claude Platform covers all four jobs. It stores uploaded files so that Messages API requests can reference them by `file_id`. In the TypeScript SDK (`@anthropic-ai/sdk`), the management methods live on `client.files`:

- `list()` enumerates the files.
- `retrieveMetadata(fileId)` reads one file's metadata.
- `delete(fileId)` removes a file.
- `download(fileId)` fetches a file's content.

Each button on her screen maps to one method. These calls need SDK 0.119.0 or later and no beta header. The Files API is not available on Amazon Bedrock or Google Vertex AI.